# Worked example: changing the prompt and the time of a Desktop scheduled task

Priya has a local scheduled task named `daily-review` in Claude Code Desktop. She wants two changes: narrower instructions, and a start time of 10am instead of 9am.

**The prompt.** Each local task keeps its prompt in a file called `SKILL.md`. Priya hasn't set `CLAUDE_CONFIG_DIR`, so she opens `~/.claude/scheduled-tasks/daily-review/SKILL.md`. With that variable set, the path would be `scheduled-tasks/daily-review/SKILL.md` under the directory it names. The file begins with YAML frontmatter holding `name` and `description`, and the body below it is the prompt:

```markdown
---
name: daily-review
description: Review recent commits each morning
---

Only review today's commits. If it's after 5pm, skip the review
and post a summary of what was missed.
```

She rewrites the body and saves. The new wording applies from the next run.

**The time.** Nothing in `SKILL.md` sets the hour, because the schedule, the folder and the enabled state are kept outside this file. Priya has two routes for those. She can open the task's detail page from **Scheduled** in the **Code** tab sidebar (**Routines** under the earlier name) and click **Edit**, which changes the instructions, schedule, folder, or other settings. Or she can ask Claude in a local Desktop session, where Claude can list, create, edit, and pause tasks:

```text
Change my daily-review task to run at 10am.
```

Since **Edit** handles instructions too, she could have made both changes in that one form.